**Q: We run Claude Code behind a Claude apps gateway with spend limits. Can my status line show dollars spent against my cap?**

It can when the gateway reports them. Your status line script reads `rate_limits.spend_limit` from the JSON on stdin, with fields that include `used_percentage`, `used_usd` and `limit_usd`. The dollar values may be missing, so fall back to the percentage. In Python:

```python
import json, sys

data = json.load(sys.stdin)
parts = []
spend = data.get('rate_limits', {}).get('spend_limit', {})
if spend.get('used_percentage') is not None:
    if spend.get('used_usd') is not None:
        parts.append(f"spend: ${spend['used_usd']} / ${spend['limit_usd']}")
    else:
        parts.append(f"spend: {spend['used_percentage']:.0f}%")
```

With `used_usd` available the segment reads like `spend: $314.12 / $500`; without it, you get something like `spend: 63%`. The `rate_limits` object itself shows up only after the first API response.